**MCP sampling (deprecated)**

Sampling is a Model Context Protocol (MCP) client feature for requesting model completions through the client. It is deprecated as of protocol version `2026-07-28`. MCP does not define a replacement for requesting completions through the client, so new implementations should integrate directly with LLM provider APIs instead of relying on sampling.